`AWS_BEARER_TOKEN_BEDROCK` holds the bearer token when you call Claude in Amazon Bedrock (the `bedrock-mantle` endpoint) through the client SDK. A bearer token is what AWS calls an Amazon Bedrock API key, and it replaces request signing with AWS credentials. It is the least preferred authentication path. Set the variable in the environment where your code runs:

```bash
export AWS_BEARER_TOKEN_BEDROCK="<token>"
```